Configuring Zoom Rooms at the level of the account, rather than one room, takes four Zoom API operations. The account profile is fetched with `getZRAccountProfile` and changed with `updateZRAccProfile`. The account settings are fetched with `getZRAccountSettings` and changed with `updateZoomRoomAccSettings`. In the partner-built Zoom plugin's endpoint inventory in anthropics/knowledge-work-plugins, which mirrors the Zoom API Hub OpenAPI document, these calls make up the tag named Zoom Rooms Account.

```
GET, PATCH   https://api.zoom.us/v2/rooms/account_profile
GET, PATCH   https://api.zoom.us/v2/rooms/account_settings
```